# The Authorization header on Get Chat Project Usage

The `Authorization` header carries the credential in the example request for `GET /v1/organizations/analytics/apps/chat/projects`, the Claude API's Get Chat Project Usage endpoint. Its value is the word `Bearer` followed by the API key, which makes the key a bearer token:

```bash
-H "Authorization: Bearer $ANTHROPIC_API_KEY"
```

The endpoint requires that this key have the `read:analytics` scope, and it is available to organizations on a Claude Enterprise plan.